**After interrupting my Claude Managed Agents session the stream went quiet. Are the workflow runs paused, still going, or dead?**

They aren't ended by the interrupt, but they could be paused or still running, and their events might not tell you which. A `user.interrupt` stops the agent's turn only. Workflow runs, the background executions of programs that the agent writes to direct other agents, stay open.

To have them carry on, send a `user.message` asking the agent to continue its runs, since they might be waiting for exactly that. Don't leave it too long: a paused run's lifetime keeps passing, and it can end with `timeout_error` while still paused. Any run that ends after the interrupt still sends `workflow_run.status_ended`, so keep listening. This is the behavior in the Claude Managed Agents beta.